An MCP group with an extension idea does not have to write a formal Specification Enhancement Proposal (SEP) before trying the idea out. It can experiment first in an `experimental-ext-` repository. This option is available to any Model Context Protocol Working Group and to any Interest Group. If an Interest Group wanted to test an extension ahead of a formal proposal, for example, this is the route it could take. The proposal that allows it is SEP-2133.